**How do I point Argo CD at a new Claude Enterprise MCP tunnel chart release? One of our clusters runs an older Argo CD, if that changes anything.**

It does. The method depends on the Argo CD version:

- **Argo CD 3.1 or later:** Set the chart's digest in the Application's `targetRevision`.
- **Versions before 3.1:** Copy the verified chart to a registry that you control and that has immutable tags, then set the chart's exact version.

In both cases, set the chart only after the upgrade procedure's checks for the new release have passed. After that, start a manual sync of the Application and watch the rollout with `kubectl -n mcp-tunnel rollout status deployment/mcp-tunnel`.